A real-estate listing company moves its API to a new domain and forwards the old one there. Browsers follow along happily. Notifications from Claude Managed Agents, still registered at the old address, stop right after the move.

Managed Agents webhook delivery never follows redirects. A `3xx` response disables the endpoint immediately, on the first attempt, and that response is not retried. The endpoint's `disabled_reason` reads:

```
auto-disabled: endpoint URL returned a redirect (3xx)
```

The registered URL has to be the final address, the one that answers the POST directly, over HTTPS on port 443 with a publicly resolvable hostname. The developer should check that the handler's route returns no redirect, then sort out the endpoint in the Console under Manage -> Webhooks, where the disable can be reversed. Events emitted in the meantime are not replayed, so the affected sessions need to be fetched for current state.